**Q: How do you test a commerce agent's memory, and where does that fit in the suite?**

Memory belongs with context-dependent requests, one of the eval types in Anthropic's "A guide to the anatomy of effective commerce agents" (September 2, 2026). That type covers requests whose right answer depends on more than the latest message: references to what is on screen, constraints carried over from earlier turns, and writes against an existing cart. For memory specifically, the guide says to check three things: that memories were extracted, that they were retrieved, and that they changed the answer. A stored shoe size that is retrieved but has no effect on the response would fail the third check.